About 2,300 hours saved per organization on average, equal to a 20% cut in development cycle time, added up to approximately 550,000 hours of development time across an entire customer base. These figures were estimates from Factory, reported in a case study by Anthropic, and they described the effect of the company's Droids, autonomous software engineering systems powered by Claude.